A WordPress plugin vendor has sketched two agents for its support backlog: one with Claude's standard tools and another that talks to GitHub, with PHP glue passing notes between them.

A single agent in Claude Managed Agents (beta) can cover both roles. The `tools` array of `$client->beta->agents->create()` can hold the agent toolset alongside an MCP toolset, the entry that points at an external tool server declared in `mcpServers`:

```php
use Anthropic\Beta\Agents\{
    BetaManagedAgentsAgentToolset20260401Params as AgentToolset,
    BetaManagedAgentsAgentToolsetDefaultConfigParams as DefaultConfig,
    BetaManagedAgentsAutoPolicy as AutoPolicy,
    BetaManagedAgentsMCPToolsetParams as MCPToolset,
    BetaManagedAgentsURLMCPServerParams as URLServer,
    BetaManagedAgentsWebFetchToolConfigParams as WebFetch,
    BetaManagedAgentsWebSearchToolConfigParams as WebSearch
};

$agent = $client->beta->agents->create(
    name: 'GitHub Assistant',
    model: 'claude-opus-5-6',
    mcpServers: [URLServer::with(name: 'github', url: 'https://api.githubcopilot.com/mcp/')],
    tools: [
        AgentToolset::with(
            defaultConfig: DefaultConfig::with(permissionPolicy: AutoPolicy::with()),
            configs: [WebFetch::with(enabled: false), WebSearch::with(enabled: false)],
        ),
        MCPToolset::with(mcpServerName: 'github'),
    ],
);
```

The code needs PHP SDK 1.0.0 or later. Agents are persistent, so this call belongs in setup, and the stored ID is passed to each session.